Drawing on earlier OAuth integrations, the developer of a grant-writing assistant for nonprofits packed the scope, redirect address and customer ID into one long link for the browser to follow.

Linked billing, in beta within Claude Platform OAuth, starts an approval differently. Your back end sends a pushed authorization request, which passes the approval's details from the server instead of through the browser. It is a POST with a JSON body to:

```
https://auth.claude.com/v1/oauth/par
```

The body carries your client ID and client assertion (a JWT from your identity provider), the nonprofit's user profile ID, the scope, your registered redirect URI, `state` and a PKCE code challenge. It also holds `connection_type` and `connection_auth_target`, which mark the request as Linked billing.

The response contains a `request_uri`. The browser redirect to `https://auth.claude.com/oauth/authorize` then carries that `request_uri` and your `client_id`.